# A signed ceiling for agent network access: the idea behind openshell-policy

The `openshell-policy` reference lives in the GitHub repository anthropics/claude-quickstarts, under `managed-agents/self-hosted-sandboxes/openshell-policy`. It runs Claude Managed Agents sessions with each session's tools inside an NVIDIA OpenShell sandbox, and it sets itself four goals:

1. A person decides the most access each kind of agent may ever have. This limit is called the ceiling.
2. No sandbox runs a policy unless OpenShell's prover has proved that policy inside the ceiling.
3. Within the ceiling, a kind of agent starts with what its sessions were seen to use. That starting set is worked out in staging and merged by a person.
4. Every step is recorded.

One question is left outside the design on purpose: what an agent should be allowed to do in the first place. The ceiling is the answer to that question, and it remains a human decision.

The work happens in two phases. **Discover** asks "what does this agent need?" It takes place in staging with proposals on, so an agent can ask for network rules. `grow` decides each proposal. `promote` and `shrink` then turn what sessions used into a diff of the `policy.yaml` belonging to the profile those sessions ran under, and a person reads and merges that diff.

**Run** asks "is it held to what we agreed?" Proposals are off. The only way `policy.yaml` changes is a reviewed commit that CI proves, and the dispatcher proves every sandbox.

Between the two phases a person steps in again, freezing the policy and narrowing the ceiling to fit it.